The thinking-block prefix check on Claude Opus 5.6 verifies that `system`, `tools`, and earlier messages are unchanged when a thinking block is sent back. How new this is depends on the model being migrated from. Claude Sonnet 5.6 has the same rule, and earlier turns must also stay unchanged when a conversation switches models. On Claude Opus 5.5 or Claude Sonnet 5.5, a request that edits earlier turns might return no error. The check doesn't run at all on Claude Opus 5, 4.8, 4.7, 4.6, 4.5, 4.1 or Claude Sonnet 5.